**We use the SDK in an odd way. Are minor upgrades riskier for us?**

*So, our team has a pretty unusual setup around the Anthropic C# SDK, the kind of edge case few people hit. A colleague says that makes minor version bumps more dangerous for us than for others. Is she right?*

She has a point. The `Anthropic` package generally follows SemVer, but a backward-incompatible change may go out in a minor version when it isn't expected to impact the vast majority of users in practice. "The vast majority" is not everyone, so a small group can still be affected, and unusual usage could put you in it. Run your tests after a minor upgrade. The other exception concerns technically public internals that aren't intended or documented for external use.